Past roughly n~30, a recurrence that grows doubly-exponentially can't be computed, so the advice is to work mod 2^m. That limit illustrates why computation stays bounded even in deep mode, the mode where it is allowed. In the tight-budget workflow, both the solving agents and the verifying agents are restricted to thinking. These rules make up the tool policy of Anthropic's math-olympiad skill in the GitHub repository anthropics/claude-plugins-official.